**Still on Opus after leaving fast mode**

Each reply from Claude in Slack ends with a footer naming the model that the Claude Tag session is using. That footer can read Opus even after fast mode, the faster and costlier output setting, has been switched off. This is expected when the session began on a model such as Sonnet and turning on fast mode moved it to Opus. To get the previous model back, ask Claude to switch models, because `!fast off` changes only the speed.